# Seed Documents in the employment-legal Cold-Start Interview

The employment-legal plugin in Anthropic's claude-for-legal repository is configured through a skill named cold-start-interview. Part 3 of that interview collects seed documents, meaning the company's own files from which the plugin learns its practice. The skill calls this step the most important part of setup, on the grounds that real documents show how a team actually works and not just what its policies say. Two inputs are requested: the current employee handbook and a set of recent employment documents.

The handbook tells the plugin what the company has promised its employees. The skill reads it for policies that vary by jurisdiction (PTO accrual, final pay, leave), for any state supplements, and for gaps, which are subjects the handbook should cover but doesn't. Both /policy-drafting and /hiring-review draw on it, cross-referencing each policy draft and each offer-letter check against existing handbook commitments.

The second input should be varied: termination memos, offer letters, severance agreements, PIPs and accommodation requests all count. Ten documents is treated as a good floor, while twenty gives a much clearer picture. Where the user has an HRIS (an HR system such as Workday) or good document visibility, the target is 10-20. Where visibility is poor, the skill accepts whatever can be pulled and marks every profile section built from fewer than 10 documents with [LIMITED DATA — N documents reviewed].

From these documents the skill extracts what got checked on terminations, what high-risk flags look like in practice, the offer letter format and standard restrictive covenant language, the severance agreement format, and patterns in what the team approves versus what policy says. As a result, /termination-review and /hiring-review work from the house format, severance posture and high-risk patterns of actual documents instead of a generic template.